A developer whose Claude API requests name Claude Haiku 4.5 may have written the model in one of two ways, `claude-haiku-4-5-20251001` or `claude-haiku-4-5`. Both convert to a single value when the code moves to Claude Haiku 5.5. There is no dated variant to look up and no alias to choose between, because the newer model has one fixed ID. The `model` field simply becomes `claude-haiku-5-5`.